**Q: I noticed little site logos beside Claude's citations in Claude Desktop on 3P. Is the app handing Google the full URL of every page Claude looks at?**

No. From version 20.10192.0, Claude Desktop on third-party (3P) shows an icon for each website that Claude finds in a web search or cites, and it does ask Google for that icon. The request carries only the site's main domain, such as `example.com`, and never the page address. A name with no public domain, such as an intranet host, triggers no request.

A HIPAA-ready organization that uses the Enterprise Admin Console sends none of these requests. Any other organization that handles protected health information needs to set `disableNonessentialServices` to `true` in managed configuration to stop them.